Eager to connect her recipe database to an AI assistant, a hobbyist programmer opens an editor and wonders what should happen before the first line of code.

The mcp-builder skill in Anthropic's anthropics/skills repository lays out a workflow for creating an MCP (Model Context Protocol) server, a program that lets LLMs interact with external services through tools. The workflow has four main phases, and Phase 1 is Deep Research and Planning; implementation comes in Phase 2. Phase 1 has four steps:

1. Understand modern MCP design (1.1).
2. Study the MCP protocol documentation (1.2).
3. Study the framework documentation (1.3).
4. Plan the implementation (1.4).

For her project, that means learning how tools should be designed, reading the specification and the SDK documentation, and reviewing the database's API before setting up a project structure.